**Missing or bad parameters in Claude Platform OAuth back-end calls**

Leaving out `state`, omitting the PKCE challenge, or naming a `user_profile_id` that isn't active in your own organization are all parameter faults in the Claude Platform OAuth beta. The pushed authorization request endpoint (`https://auth.claude.com/v1/oauth/par`) and the token endpoint (`https://auth.claude.com/v1/oauth/token`) answer failures with JSON that holds `error` and `error_description`. For a required parameter that is absent or not valid, the `error` field reads `invalid_request`.